An agency that audits websites kicks off many client sessions at nine each morning. Some helpers stop, and their error messages mention a rate limit. The helpers are threads of workflow runs in Claude Managed Agents (beta), programs that agents write to run many other agents.

Besides the Messages API rate limits for each model, the server limits how much all of an organization's sessions do each minute. A thread that meets this limit stops, and its own stream gets a `session.error` whose message names a rate limit. The developer should wait a minute before asking the agent to continue. Sessions with async tools behave differently: there the server instead retries a tool call that meets this limit.